**Raising the retry count for one job without a second Java client**

Imagine a batch job that needs more retries than the rest of your application. Building another Anthropic Java SDK client would duplicate the connection and thread pools, yet changing the shared settings would touch every other call. The SDK lets you derive a temporary configuration that runs on the existing pools while the original client or service stays as it was. The method for this is `withOptions()`:

```java
AnthropicClient clientWithOptions = client.withOptions(optionsBuilder -> {
    optionsBuilder.maxRetries(42);
});
```

The same lambda can also call `optionsBuilder.baseUrl("https://example.com")`.